**Aren't `not_checked` and `unreadable` the same thing? I've been grouping them together as "bad file" in my alerts.**

They should be kept apart, because only one of them blames the file. Both are `type` values of `purview_sensitivity_labels` in a `claude_file_text_extracted` activity from the Compliance API (`GET /v1/compliance/activities`), and both concern reading Microsoft Purview sensitivity labels.

With `"not_checked"`, the read was never made or was not completed for a reason unrelated to the file's content, such as a timeout. With `"unreadable"`, the file itself prevented the read, for example because it is damaged or in an older Office format such as .doc. Labelling a `"not_checked"` event as a bad file would therefore be wrong.